**New rules, servers, and skills after changing directory in Claude Code**

Environment variables from your old project's settings are still active, the new project's `env` values sit on top of them, and the new project's hooks and permission rules are already in force. Its skills and subagents are available too. So are the local-scope MCP servers you registered there, its `.mcp.json` servers once they pass the approval used at startup, and the plugins it enables unless they need an install. This is the state of a Claude Code session, v2.1.246 or later, immediately after it moves with `/cd`.